**Archive Federation Rule: method and path**

Archive Federation Rule is the Claude API endpoint that archives one federation rule, an authorization rule that binds an external OIDC identity to Anthropic. It is a POST request:

```
POST /v1/organizations/federation_rules/{federation_rule_id}/archive
```

The endpoint has one path parameter, `federation_rule_id`. It is a string, and it holds the ID of the federation rule to archive. The caller authenticates with an OAuth access token that has the `org:admin` scope, because Admin API keys are not accepted here.